`BetaTelemetryDestination` is the beta Claude API object for an OpenTelemetry destination, and its `type` value is `telemetry_destination`. It is made up of four things: an OTLP/HTTP endpoint, the request headers sent with every delivery to that endpoint, what the exported spans contain, and which workspaces it covers. Each destination belongs to an organization. Spans from a workspace go to every enabled destination that covers that workspace.